**How to troubleshoot a hookify rule**

Hookify, a plugin in Anthropic's claude-plugins-official repository, stores each hook rule in a markdown file named `.claude/hookify.{name}.local.md`. That file belongs in the project's `.claude/` directory, under the current working directory, and never in the plugin's own `.claude/` directory. The plugin's `/hookify` command file describes three problems and the checks for each.

**The rule file could not be created**

1. Run `pwd` to see the current working directory.
2. Make sure that `.claude/` exists, and create it with `mkdir` if it is missing.
3. Switch to the absolute path `{cwd}/.claude/hookify.{name}.local.md` if needed.
4. Confirm with Glob or `ls` that the file is now there.

**The rule exists but does not trigger**

1. Verify that the file sits in the project's `.claude/` and not in the plugin's.
2. Open the file with the Read tool and check that the pattern is correct.
3. Test the pattern against sample text.
4. Look for `enabled: true` in the frontmatter, the YAML block at the top of the file.

**The rule blocks too much**

Two fixes are available. One is to edit the rule file and replace `action: block` with `action: warn`, so that the message is shown and the operation is allowed. The other is to make the pattern more specific. Whichever edit is chosen, it takes effect on the next tool use.